A request for a single Managed Agents agent on Amazon Bedrock comes back as one object that describes that `agent`. The request is `GET /anthropic/v1/agents/{agent_id}`, the Get Agent (Amazon Bedrock) endpoint of the beta Claude API, and its example response has status 200 with a JSON body. The type name of the returned object is `BetaManagedAgentsBedrockAgent`.